The Team plan of Claude for Nonprofits, Anthropic's offering for nonprofit organizations, includes both Claude and Claude Code, Anthropic's coding tool. It comes with the Claude for Nonprofits skills pre-installed and with nonprofit plugins. Administrators get single sign-on (SSO), domain capture, and central billing and administration. Users have access to file creation for docs, slides, spreadsheets and PDFs, along with nonprofit guides and docs.